**Troubleshooting: changing instructions in a running Claude Opus 5.6 conversation**

*Symptom: a 400 error appears after you edit the system prompt.*

An application that calls Claude Opus 5.6 through the Claude API changes its system prompt partway through a conversation, and the next request is rejected. Editing the system prompt mid-conversation can fail the API's prefix check, which returns a 400 error. Apply system prompt changes only when a new conversation starts. For a conversation already under way, leave the system prompt untouched and put the added instructions in a new message.

This case can come up during migration. Suppose you moved from Claude Opus 5.5, kept your prompts as recommended, and then confirmed a documented Opus 5.6 behavior that calls for new text. The new text belongs in the system prompt of fresh conversations, while older conversations receive it as a new message.

*Symptom: the model disregards a system message placed after tool results.*

A system message that you add to the conversation may sit directly after tool results. If Claude Opus 5.6 ignores a system message in that position, begin the message with an introductory line.

*Before you edit anything.*

Check that the problem is one you have actually seen on Claude Opus 5.6. Prompts that run on Claude Opus 5.5 are meant to carry over, with changes only where a documented behavior shows up. If your prompts date from an earlier model than Opus 5.5, read the Opus 5.5 prompting guide before applying Opus 5.6 patterns.